**A locked login keychain on a Mac and the reported MCP status**

A locked login keychain on a Mac led the Claude Agent SDK to report a different status in older versions of Claude Code. In those versions, a Model Context Protocol (MCP) server that returned an authorization challenge showed `needs-auth`, the status that otherwise means no usable sign-in was found, where `failed` would now signal the unreadable credential store. MCP servers are what connect an agent to external tools. The older behavior applied to versions before Claude Code v2.1.307.